**Q: What does Brellium use Claude for?**

Brellium's CEO and Co-Founder, Zach Rosen, names three uses in his statement on Anthropic's healthcare solutions page. Claude powers Brellium's clinical extraction engine, it shortens implementation timelines, and it gives the company's GTM (go-to-market) team "dev-level capabilities." Rosen connects these gains to Brellium's customers: "The faster we build, the faster clinics get out of manual chart review and back to patients." He sums up the effect by saying Claude lets Brellium punch way above its weight in healthcare AI.